A covenant review examines the protections that a lender writes into a credit agreement for itself, and credit firms once paid outside teams a great deal to prepare one manually. Extracting and synthesizing the covenants was already possible in Hebbia's Matrix product using earlier Claude Sonnet and Opus models. The remaining steps are checking covenants against live monitoring data, flagging risks, and drafting the review along with an internal memo. In July 2026, Hebbia was reaching for those steps with Claude Fable 5.